Nightly integration tests for a bike-share support bot leave debris behind: test environments, finished sessions, throwaway vaults and scratch memory stores. The engineer wants one teardown routine instead of four and needs to know whether the method names line up.

They do. In Claude Managed Agents (beta), these four resources offer the same six methods: `create`, `retrieve`, `update`, `list`, `delete` and `archive`. In Python the teardown can look up each resource with `list` and remove it with `delete` on:

```
client.beta.environments
client.beta.sessions
client.beta.vaults
client.beta.memory_stores
```

TypeScript shares the method names. Go offers `New`, `Get`, `Update`, `List`, `Delete` and `Archive` on `Environments`, `Sessions`, `Vaults` and `MemoryStores` under `client.Beta`.

The routine cannot be extended unchanged to every other resource. Agents and session threads have `archive` and no `delete`, and archiving is permanent. Session resources and individual memories can be deleted and cannot be archived.